**Q: What kind of job is `xhigh` meant for, and can Claude Sonnet 4.6 run it?**

`xhigh` is the effort level for long-horizon work: agentic and coding tasks that run for over 30 minutes with token budgets in the millions. Effort is the Claude API setting for how many tokens the model spends, and `xhigh` sits between `high` and `max`. Claude Sonnet 4.6 can't use it. Support for `xhigh` covers Claude 4.7 and later models, such as Claude Opus 4.7 and Claude Fable 5.2. Three models accept `max` yet lack `xhigh`: Claude Sonnet 4.6, Claude Opus 4.6 and Claude Mythos Preview. To use `xhigh`, move the workload to a Claude 4.7 or later model.